To hold every person in a Claude for Government tenant to one value, a tenant administrator needs the setting to be read-only for all organizations, for tenant-wide group settings, and for organization group settings alike. Expanding the setting on the tenant Config page, choosing **Must use this value**, and saving achieves that reach. The result is a lock at the tenant level, and it covers the whole tenant.